**The Client secret for in-app Google sign-in**

The **Client secret** is generated together with the Client ID when an administrator creates the Desktop-app OAuth client for Claude Desktop on 3P's in-app Google sign-in to Google Cloud's Agent Platform (formerly Vertex AI). Despite its name, Google does not regard this value as confidential for installed applications. PKCE and the loopback redirect (`http://127.0.0.1:<port>`) protect the flow. The secret is therefore safe to distribute in a managed configuration profile.